# Questions about Claude on the web versus the desktop app

**Will my projects and connectors behave differently if I install the desktop app?**
No. Conversations, projects, memory, skills, uploads, voice, and connectors such as email, calendar, Slack, and Drive work the same on the web, your phone, and the Claude desktop app.

**Then what is the desktop app for?**
It puts Claude on your computer, so Claude opens from any app with a shortcut, works in more of your apps and websites, and directly reads, edits, or saves files in your folders. You can download it for Mac, Windows, or Linux (beta).

**Can one request use my files, my accounts, and websites at once?**
In the desktop app it can. For example: "Read the deck in my Pitch folder, check my calendar for the client meeting, and look up their latest news on their website." The folder is local, the calendar comes through a connector, and the news comes from the web.

**Do I need the desktop app for Claude to work in my own Chrome?**
No. The Claude in Chrome browser extension lets a task work in your Chrome whether that task is in Claude on the web or in the desktop app. The same extension opens Claude beside the page you are viewing.

**Can I teach Claude a routine by showing it?**
Yes. Skills are saved instructions for repeating a workflow your way, and the desktop app lets you record one instead of writing it. Open the plus menu in the message box to start, do the task once while saying what you are doing, and choose Done. Review the proposed skill and save it. Keep passwords, secrets, sensitive information, and private conversations out of the recording.